Omitting `exchange` from the `oauth_exchange` credentials moves the token request from the self-hosted Claude Managed Agents server to your HTTP callback. The callback gets the access token itself and returns it in the `assertion` field, and the server sends that value to the model gateway. Use this form when `client_id`, `scope`, `params`, and `auth` can't meet your token endpoint's requirements.

```yaml
inference:
  credentials:
    supplier: oauth_exchange
    assertion:
      url: "https://app.example.com/assertion"
      auth: { type: mtls, cert_file: /etc/callback/client.pem, key_file: /etc/callback/client.key }
```